**Q: We've got three questions still out to the customer. I figure the claude-for-manufacturing intake skill holds off on a bid/no-bid recommendation until they reply, yes?**

It doesn't hold off. The intake form contract for `customer-inquiry-intake` says the recommendation never waits for open questions. It exists already and is marked as provisional: the required boolean `recommendation_provisional` is true while any question is open.

While the recommendation is provisional, the form also requires `would_change_recommendation`. Each entry in that list names the open question, the line it affects (or `all`), and what that line's recommendation becomes under which answer. With three questions outstanding, you can read the current recommendation today and see which customer answers would change it, and for which lines.